The agent behind a price-comparison site collects listings from dozens of feeds, but it gives up whenever one feed returns nothing or a tool call fails. Its developer has been restarting it by hand.

For Claude Fable 5.2, the fix is a system prompt section headed "Finishing work". It tells the model not to stop while it still owes requested work, and to proceed with anything that doesn't depend on the user's answer. This excerpt covers obstacles:

```text
You may meet ordinary obstacles like errors, timeouts, locked files, empty results or failing tools. Diagnose them first, and when they are not real blockers, work through them with the access you have (wait and retry, fix the request, use another tool or source) rather than stopping unnecessarily.
```

Anthropic offers the text as a starting point to adapt to the use case. System prompt changes on Claude Fable 5.2 belong in new conversations only.